Is a large language model (LLM) even the right tool? A telecom tower company's engineering lead has to answer that before assigning anyone to the backlog of ground leases and easements.

Five indicators point toward using an LLM such as Claude to summarize legal documents:

1. There is a high volume of documents to review efficiently and affordably.
2. Key metadata, such as parties, dates or clauses, has to be extracted automatically.
3. The team wants clear, concise and standardized summaries.
4. The summaries need precise citations.
5. The goal is to streamline and expedite legal research.

The lead checks the project against each one. The lease backlog matches the first, the planned table of landowners and expiry dates matches the second, and the lawyers' request for a uniform one-page overview matches the third. Those matches are the case for building on Claude.